When a conflict on a new litigation matter has been waived, the intake record in Anthropic's claude-for-legal litigation-legal plugin notes the waiver's existence, its signer and its location. The intake does not draft the waiver document. A rationale for the conflict waiver is required, and the case is expected to be rare. This is how the `/matter-intake` skill handles the conflicts status `waived`.